Which tool should handle what? A developer making an assistant for podcast editors faces that question. The assistant uses `claude-opus-5-6` and has a client-side bash tool on the editor's workstation, where the episode files live, plus the Claude API's code execution tool, which runs in a container hosted by Anthropic. Sometimes Claude reaches for the sandbox to inspect an episode folder that isn't there.

The recommended system prompt divides the work with two lines:

```text
- Use the code_execution tool for general-purpose computation in Anthropic's sandboxed environment
- Use client-provided execution tools (e.g., bash) when you need access to the user's local system, files, or data
```

Listing the editor's recordings touches local files, so it belongs to bash. Calculating ad-break timestamps from a set of durations is general computation, so it belongs to `code_execution`. The same prompt should also state that variables, files and state don't persist between the environments.